**Worked example: following a feature branch to release with Quality Supervisor**

Consider a QA lead whose team keeps its tests in Qase and uses Quality Supervisor, a plugin from the Claude marketplace. A feature branch is nearing completion. The component behavior below is as the plugin's listing describes it.

*Before testing.* The lead asks for an impact analysis of the branch. The `analyzing-change-impact` component analyzes what the branch changes and returns two things: an impact analysis written for QA, and a regression/new checklist. The work is grounded in the Qase cases the project already has.

*After the test run.* Several tests fail, so the lead asks for triage. With `triaging-test-failures`, the run's failures are clustered by error signature. Real product bugs are separated from automation, environment and flaky noise, and defects are filed.

*At the release decision.* The lead asks whether the team is ready to ship and names the milestone as the scope. A test plan or a set of runs would also be a valid Qase release scope. The `assessing-release-readiness` component responds with a go / no-go assessment backed by evidence.

*At the end of the sprint.* For a visual summary, the lead requests a "Quality Pulse" report card for the project. It is built by `reporting-quality-pulse` as a styled HTML card. The lead picks the sprint as the period, though daily, weekly, biweekly, monthly and custom date ranges are available as well.